Halfway through a task on a bird-sighting app's location parser, a coding agent built on a current Claude model (Claude 4.6 or later) writes a small Python script that nobody requested, runs it, and only then edits the parser. The developer suspects a fault and considers blocking file creation altogether.

The behavior is a known one. Claude's latest models might sometimes create new files for testing and iteration, particularly when working with code. These files, most often Python scripts, act as a temporary scratchpad where Claude tries things out before saving its final output. Using temporary files this way can improve outcomes, particularly for agentic coding, so a ban would remove a habit that can help. If leftovers are the real annoyance, the developer can let the scratch work happen and instruct Claude in the prompt to remove those files at the end of the task.